Amara, a graduate student working over SSH in the Code tab of Claude Desktop, previews an HTML results page in the Browser pane. Her sortable table works, one chart is empty, and the notice above the preview reads `Parts may be missing here`.

The useful clue is that the notice doesn't mention scripts. In SSH and WSL previews, that means scripts written in the file itself are running. What stays empty is a chart that loads its library from the web.

To see the complete page, Amara looks for an **Export** button on the notice. If it is there, she selects it and opens the saved file in her regular browser, where content from the web does load.